Kwame has five items for a school-timetable app: a new login page, an export fix, and three changes that all edit the same calendar module. He wants several Claude Code instances working at once, and his first instinct is one instance per item.

With parallel sessions, which are full Claude Code instances in separate Git worktrees, the dividing line is files rather than tickets. The engineer splits the work into tasks that touch different files, using the plan produced in plan mode to see where the work is independent. Tasks that share files run in a single session, one after another. For Kwame that gives three sessions: one for the login page, one for the export fix, and one that handles the three calendar changes in sequence, provided his plan shows the three groups touch different files.